GC AI is a plugin listed in the Claude marketplace at claude.com/marketplace/plugins/gc-ai. Its listing says that it lets people work in their GC AI legal knowledge base from Claude. Three kinds of work are named: uploading documents, running review playbooks, and asking questions grounded in the user's own files. All of this is done acting as the user, which the listing phrases as "all as you."